Code that writes an RBAC Group's Claude Code managed settings through the beta Claude Code Managed Settings API for Claude Enterprise organizations should expect more than the general HTTP errors. A 403 from the Set RBAC Group Claude Code Managed Settings endpoint can carry `sandbox_egress_restricted`. A 400 can carry, among other codes, `settings_history_limit_exceeded`, `settings_document_limit_exceeded`, `request_body_timeout`, `cmek_key_disabled` or `cmek_feature_unsupported`. Each of these codes is read from the response body at `error.details.error_code`.